During a two-week pilot, an operations lead at an Enterprise-plan retailer switched Claude on by hand in #store-support. The pilot is over, and she wants the channel to do whatever its workspace does, without her maintaining it separately.

In Claude Tag, which runs `@Claude` in Slack, turning on **Enable Claude Tag in this channel** or **Enable Claude Tag in this workspace** does more than switch Claude on. It routes that channel or workspace to **New**, the **Claude Tag version** value under which bundles, skills, and custom instructions apply. The channel now carries its own setting.

To make it follow its parent again, she opens the channel's page from the **Channels** tab under **Claude's access** at `claude.ai/admin-settings/claude-tag` and clicks **Use inherited setting** under the switch, at the top of the **General** tab.